Asking Claude a question from a C# program takes two namespaces, a client and one call. With the Anthropic C# SDK, import `Anthropic` and `Anthropic.Models.Messages`, then construct an `AnthropicClient` with no arguments. Describe the request in `MessageCreateParams`: the model id (here `claude-opus-5-6`), a token limit (here 1024) and the messages, each user turn being a `UserMessageParam`. Awaiting `client.Messages.Create` returns the response.

```csharp
using Anthropic;
using Anthropic.Models.Messages;

AnthropicClient client = new();

var response = await client.Messages.Create(new MessageCreateParams
{
    Model = "claude-opus-5-6",
    MaxTokens = 1024,
    Messages =
    [
        new UserMessageParam { Content = "What color is grass?" },
    ],
});
```